Managed `env` or the launching shell is where environment variables have to be set for Claude Code's managed policy helper to receive them. Values placed in a user settings file, or in a file passed with `--settings`, no longer reach it after release 2.1.323. In managed settings the helper goes by the name `policyHelper`.